Finance at a hotel group approves software spending that lands on its existing Azure bill, and anything else takes months. A developer there wants Claude to draft replies to guest reviews and fears that a cloud-hosted route would offer only a cut-down interface.

Claude in Microsoft Foundry launched on November 18, 2025, to bring Claude models to Azure customers. Three properties of the launch matter to this team. Billing ran through Azure, which satisfies finance. Authentication used OAuth. And the offering exposed the full Messages API, including extended thinking, prompt caching (5-minute and 1-hour), PDF support, the Files API, Agent Skills, and tool use.

The developer could therefore build the review assistant against the Messages API in Microsoft Foundry and have the charges appear with the group's other Azure spending.